**Same `scope`, no unlink: renewing access without a refresh token**

`scope` stays the same when you send a customer to approve again on an active Linked billing connection that has no refresh token, meaning the customer did not approve `offline_access`. The new approval gives you a new access token, and you don't unlink. One case differs. If an access token leaked, unlink the customer before the new approval, because approving again doesn't revoke the leaked token. Linked billing runs on Claude Platform OAuth, which is in beta.